**What goes into the container image for the Claude apps gateway, and where do I get the binary? We're on ARM with a musl base.**

You build the image yourself around the native `claude` binary from the standard Claude Code release. Download the Linux build of a pinned release from:

```text
https://downloads.claude.ai/claude-code-releases/<version>/<build>/claude
```

Replace `<version>` with a release number from the changelog, such as `2.1.309`. For `<build>`, use `linux-x64` or `linux-arm64` to match the image architecture, and append `-musl` when the image is musl-based. An ARM image on musl at that example version would use:

```text
https://downloads.claude.ai/claude-code-releases/2.1.309/linux-arm64-musl/claude
```